The Upwork plugin for Claude includes lookup tools, whose names continue with `get_` or `list_` after the `upwork__` prefix. Examples from its Claude marketplace listing are:

```
upwork__get_account
upwork__list_accounts
upwork__get_agency
upwork__get_profile
upwork__get_job_posting
upwork__get_messages
upwork__get_draft
upwork__get_rate_insights
upwork__get_upload_status
upwork__list_client_invitations
upwork__get_tool_help
```

The names cover accounts, an agency, a profile, a job posting, messages, a draft, rate insights, upload status, client invitations and tool help.